A newly hired administrator inherits her company's Claude organization from a predecessor who left few notes. Many security options have been switched on or off over time, and she wonders how they line up with what the vendor suggests.

Security Center is the feature for that check. It compares an organization's security settings to Anthropic's recommended configuration, where there is one; the comparison therefore covers the settings for which a recommendation exists. She finds it in Organization settings.

Two conditions apply. Security Center is in beta, and it is available on Enterprise plans only, so her company needs to be on Enterprise for her to use it. Anthropic lists it among the tools for deploying and managing Claude Code across an organization.